A web developer at an agency is tired of clicking through an old intake form by hand to test it. She hopes Claude can watch her screen, move the pointer and type into the fields, or drive her browser for her.

That route is closed in Claude Desktop on Claude for Government. Computer use, the feature where Claude sees the screen and controls the mouse and keyboard, isn't available there. The built-in browser and Claude in Chrome aren't available either.

One related capability remains for development work. In Code, the Claude Desktop mode for software development, Claude can still preview an app from a local development server. If she is rebuilding the form and runs it on a development server on her machine, she can open a Code session and have Claude preview it there.